The run log of a car-wash franchise's reporting tool prints bare values like `sesn_abc123`, and the developer wants each line to carry a clickable link for looking into that Claude agent run. Claude Managed Agents (beta, `managed-agents-2026-04-01`) has a trace URL for each session, and she can assemble it from two pieces: the workspace and the session ID that `POST /v1/sessions` returned.

```
https://platform.claude.com/workspaces/default/agents/sessions/sesn_abc123
```

The final segment is the session ID. The segment after `/workspaces/` depends on the API key. It reads `default` when the key is in the Default workspace; when the key is not, the workspace ID takes the place of `default`. Her production key belongs to a separate workspace, so the logging code should read the workspace segment from a setting instead of hard-coding `default`. The host also differs from the API's: `platform.claude.com` rather than `api.anthropic.com`.